Before letting agents loose on a freshly upgraded deployment, the operator of a flower-delivery service asks each team not to try anything that could close the road back to the previous version. A request in chat is weak protection when a configuration switch exists.

On self-hosted Claude Managed Agents, set `workflows.enabled` to `false`. That prevents an agent from starting a first dynamic workflow run. Timing matters, because releases 0.18.0 and earlier refuse the database once any agent has started such a run, including one that failed. From that point, returning to those releases means restoring the backup and losing everything written since the backup started.

The setting covers only this trigger. The same releases also refuse the database once all servers have had `skills.store` at the same time, even if it is removed later.